A dynamic workflow run in Claude Managed Agents puts several agents on one job, which suits work made of many pieces. Typical cases are a review of hundreds of documents, a cross-check over many sources, and one step repeated across many items. Every agent in the run consumes tokens, so the session has to carry a budget. For that reason dynamic workflows stay off when the job is simple, when the agent's cost is meant to be kept down, or when the user has said not to use them.